A long `switch` over every possible form clutters the code of a car-rental assistant. Its Go developer only needs to correct one nested value in a Claude API request, whichever form the value's parent happens to take.

In the Anthropic Go SDK, such a parent is a request union: a struct holding one `Of`-prefixed field per variant, of which only one can be non-zero. Subproperties are reachable through methods on the union struct itself, which return a pointer to the value if it is present. Writing through the pointer changes the request, and a nil check comes first because the value may be absent. The illustrative `AnimalUnionParam`, with variants `OfCat` and `OfDog`, shows the pattern:

```go
if address := animal.GetOwner().GetAddress(); address != nil {
	address.ZipCode = 94304
}
```

No branch on `OfCat` or `OfDog` is needed.